**How can I tell ahead of time whether dropping just the opening think would help my Claude chat app?**

Ask two things. Is time to first visible output (the wait until the user sees any of the reply) the wait that matters in your app? And do Claude's replies open with a long think? If both answers are yes, turning off only up-front thinking can help. If replies don't open with a long think, it won't, because that is the only situation where this lever helps. It can also cost quality, so test it on your eval. Support on the Claude API varies as well: some models accept the setting at some effort levels, others reject it, and it may not combine with per-message effort.